**Thinking on Claude Platform: what an application can see and measure**

Thinking is the reasoning that Claude does on the way to a response. On Claude Platform, a developer who uses adaptive thinking works with that reasoning through thinking blocks. Three operations on the reasoning come up first: reading it, streaming it, and counting the tokens that it takes.

Reading and streaming concern visibility. An application does not have to hold everything back until the final answer is ready. It can stream a summary of Claude's thinking, put that summary on screen as it arrives, and then display the answer. The user sees two things in a fixed order: the summary first, the answer second. Anthropic's example named "Streaming thinking summaries" shows this pattern with a sample and its result.

Counting concerns measurement. Because the tokens spent on reasoning can be counted, a developer can treat them as a quantity to track and does not need to guess at them. A related measurement applies to effort levels. The method in Anthropic's "Comparing effort levels" example is to take a single prompt, send it once at each effort level, and compare two results across the runs: how many tokens were used and how much time passed.

For practice with reading, streaming and token counting together, the Claude cookbook has a recipe called "Work with thinking blocks", at https://platform.claude.com/cookbook/extended-thinking-extended-thinking. It uses adaptive thinking.